**Decision guide: desktop, game-engine or headless Zoom Video SDK**

Zoom Video SDK lets developers build custom video sessions with their own UI. The `build-zoom-video-sdk-app` skill in the Zoom plugin for Claude describes four platforms that are neither browser nor phone targets. The questions below sort them using the skill's own descriptions.

**Is the program a headless bot?** Choose Linux. The skill presents the Linux Video SDK as a C++ SDK aimed at headless bots, with raw media capture and injection. Its overview is `linux/SKILL.md`, with more detail in `linux/linux.md` and an API reference in `linux/references/linux-reference.md`. Zoom's official sample for this platform, as listed by the skill, is `videosdk-linux-raw-recording-sample` under github.com/zoom.

**Is it a Windows desktop application?** Choose the Windows SDK. It is also C++ and also supports capturing and injecting raw media, so what separates it from Linux in the skill's account is the target: desktop applications instead of headless bots. The guide is `windows/SKILL.md`.

**Is it a native Mac app?** Choose the macOS Video SDK, which the skill describes as being for native desktop apps with custom session windows. Start at `macos/SKILL.md`.

**Does video belong inside a game engine?** Choose Unity. The skill calls the Unity Video SDK a wrapper for game-engine integration, with a scene-driven UX, and documents it in `unity/SKILL.md`.

**Is raw media capture or injection the requirement?** The two platform guides that the skill labels with this capability are Linux and Windows.

For material beyond these guides, the skill names https://developers.zoom.us/docs/video-sdk/ as the official Video SDK documentation and https://devforum.zoom.us/ as the Zoom developer forum.